NumbersGame MCP does more than read from QuickBooks Online and Xero; its Claude marketplace listing says that it also writes back to the ledger. The plugin creates new records and updates existing ones of eight types: invoices, bills, payments, journal entries, credit memos, estimates, purchase orders and sales receipts. A user makes these changes from within a conversation with Claude.